**Can I use Claude message threads through a cloud provider?**

*Our agent runs against Claude on Microsoft Foundry, and another team uses AWS. We'd love to stop resending the whole history every turn. Is the threads feature only on Anthropic's direct API?*

It reaches further than that. Message threads, which store a conversation server-side for a short time so each turn sends only new messages, are offered in beta through the Messages API on four platforms:

* Claude API
* Claude Platform on AWS
* Claude Models on Google Cloud (Anthropic managed)
* Microsoft Foundry

Your Foundry agent is covered, and so is the other team if it uses Claude Platform on AWS specifically. The status is beta on all four, and requests need the `thread` parameter and the beta header `message-threads-2026-08-12`.